**Briefing: Four Questions About LegalZoom in the Claude Marketplace**

**What is being offered?**
A LegalZoom connector that pairs AI-powered document review with guidance from attorneys. Its Claude marketplace listing sums up the offer as attorney guidance and tools, and carries an "Add to Claude" link.

**Is it meant for companies or for individuals?**
Both are named. The listing's tagline refers to "business & personal needs", and its description runs "from contract questions to small business matters."

**When does a human attorney become involved?**
The listing's condition is that a matter requires professional expertise. In that case, it says, the user is routed directly into LegalZoom's network of vetted attorneys. Two qualities are claimed for the guidance that follows: it is timely, and it is specific to the jurisdiction.

**Which tools does the connector provide?**
There are eight, given here in the order and exact spelling of the listing:

- `check-attorney-consultation-entitlements`
- `get_consultation_topics`
- `get_valid_locations`
- `get_attorney_availability`
- `request_attorney_review`
- `attach_document_to_attorney_review`
- `prepare_document_upload`
- `add-bap-to-cart`

The first and last names are hyphenated, and the six between them use underscores. Four of the eight contain the word "attorney", in keeping with the connector's emphasis on attorney guidance, and two contain the word "document". The listing supplies only the names, with no parameters or per-tool descriptions.